# How to Mention Documents and Run Commands in the Course's CLI Chatbot

This guide covers the chatbot that learners build in the Claude Academy course "Claude with Amazon Bedrock". It is a command-line program for chatting with a set of documents, created as practice with both the client side and the server side of the Model Context Protocol (MCP). Besides ordinary chat messages, its prompt accepts two special forms of input.

## Mention a document with `@`

1. Type `@` in the prompt.
2. Look through the list of available documents that appears. Every entry carries the label "Resource".
3. Complete the mention in the form `@doc_name`.

The list includes names such as these:

```
deposition.md
design.md
financials.md
outlook.md
plan.md
spec.md
```

A prompt that mentions one of them could read:

```
What does @plan.md say?
```

## Run a command with `/`

Commands use a different prefix. To execute one, type a slash followed by the command's name:

```
/command_name
```

Here `command_name` is a placeholder for the name of the command you want, just as `doc_name` stands for a document's name.

## Where the documents live

The documents you mention are fake ones supplied for the exercise. All of them, whether PDFs, spreadsheets, text files or markdown files, are held in memory rather than on disk. The project makes that choice to stay simple and to keep attention on MCP concepts.